A platform engineer supports a dozen teams whose agents call language models and connect to internal systems in their own ways. He worries most about an agent deleting records or overwriting something important with no person checking first, and he wants different systems to have different access rules.

Runlayer's MCP & LLM gateway is designed for this. Runlayer, an AI security and enablement platform powered by Claude, routes all MCP traffic (agents' connections to other systems) and all LLM traffic (calls to large language models) through one gateway. Permissions are set per connector, so the engineer can treat each system separately. Tool calls that are potentially destructive require human approval, which puts a person in front of the kind of deletion or overwrite he is concerned about.